"I copied the name straight from my configuration, so why does the rule do nothing?" A data analyst had set up an MCP server in Claude Code under the name `my.server` and typed that name, dot included, into an allow rule.

In a Claude Code MCP permission rule, the `<server>` part of `mcp__<server>__*` has to be written the way it appears in that server's tool names, which can differ from the configured spelling. Characters such as `.` or spaces become `_` there. The server she configured as `my.server` is therefore matched by this rule:

```json
{
  "permissions": {
    "allow": ["mcp__my_server__*"]
  }
}
```

The trailing `*` covers every tool from the server. A name containing a space gets the same treatment, with an underscore where the space was.